Fatima created a workspace for her agency's new data team yesterday. It shows up in her list, yet it is empty: the two new hires weren't placed there, and four analysts who transferred are still with their old group.

Creating an organization in Claude for Government does not decide who joins it. Before people can use a newly added organization (a workspace with its own users, seats, spend caps and settings), the tenant administrator adds a routing rule on the Identity and access page. The rule places the right people in the new organization when they sign in or are provisioned. A routing rule can also move people who are already in another organization, which covers Fatima's four analysts. Since a user belongs to only one organization at a time, a move takes them out of the old one.